**Fields of an attachment object in hillclimb eval data?**

In `/claude-api hillclimb` eval data, each artifact is one object inside an `attachments` list. It carries a `kind`, such as `pdf`, `html`, `image`, `svg`, `json`, `text` or `file`, and a `ref` holding the path. An `alt` description is optional.

```json
"attachments": [{"kind":"pdf","ref":"baseline/inputs/case_3.pdf","alt":"source doc"}]
```

Write `ref` relative to the flow root, which is why this path starts at `baseline/`. That rule holds for both report types. The full report's viewer displays supported kinds in place, while the lite report displays no attachments and leaves you and the analyzer (the step that reads transcripts between rounds) to open the referenced files directly.